**Q: Plenty of models look great in a demo. What did Athena Intelligence say set Claude apart once real work started?**

Athena Intelligence CEO Brendon Geils pointed to instruction-following. In Anthropic's case study he said, "Claude reliably executes complex, detailed, multi-page instructions where other models drift or generate false information," and called this "the difference between an AI that demos well and one that operates in production." The Athena team added an observation about long tasks: Claude kept its quality consistent across workflows with dozens of decision points and hundreds of pages of context, while competitors degraded as complexity increased. These are Athena's own assessments. At the time of the case study, Athena ran most autonomous workflows on Claude Sonnet 4.5 and harder ones on Claude Opus 4.6.